**One `system` message at the top, one `developer` message near the end. What does Claude really receive through the OpenAI SDK?**

A single combined string, placed before the whole conversation. OpenAI's API permits those roles anywhere in a chat, but Claude's OpenAI SDK compatibility layer hoists them: it joins all system and developer messages with one newline (`\n`) between them and sends the result as the top-level `system` field.

```python
messages=[
    {"role": "system", "content": "You are a travel guide."},
    {"role": "user", "content": "Plan a day in Lisbon."},
    {"role": "developer", "content": "Keep it short."},
]
```

With this Python list, `system` becomes `"You are a travel guide.\nKeep it short."`. For both roles, `content` is fully supported though relocated, and `name` is ignored. Instructions that must arrive partway through call for mid-conversation system messages in the native Claude API.